For a sailing-trip planner, the agent has to query a paid weather API from a shell command. The provider offers no MCP server, only a REST endpoint and an API key, and the developer would rather not write that key into a file in the agent's workspace.

In Claude Managed Agents (beta), the first choice for a non-MCP API or CLI that needs a secret is a vault, the platform's credential store. The developer saves the key as an `environment_variable` credential, and the secret is substituted at egress, meaning as the request leaves.

That approach doesn't fit every setup. Self-hosted sandboxes, where tools execute in your own infrastructure, are one example. The alternative there is to keep the secret host-side via a custom tool: the agent calls the tool, the planner's application makes the weather request with the key, and it sends the tool result back to the session.